**Q: When did the Python SDK get custom tools and hooks? And can a custom tool hand back an image, such as a chart?**

Both arrived in version 0.0.22, when the package was still the Claude Code SDK for Python (renamed the Claude Agent SDK in 0.1.0). That release introduced hooks, and it introduced custom tools implemented as in-process MCP servers. MCP is the Model Context Protocol, and "in-process" means the server runs inside your application's own process.

Images came later: version 0.1.4 let tool calls to SDK MCP servers return image content blocks. A custom tool that returns a chart as an image content block therefore needs 0.1.4 or later.